During code review at an e-bike rental company, someone asks which base image a rebuilt container starts from, and who looks after the result. The container is part of an MCP tunnel in Claude Enterprise and must trust the certificate authority (CA) of a TLS-intercepting forward proxy.

The base is Anthropic's published image, fixed to the digest that the team verified with cosign. The Dockerfile declares `ARG IMAGE` and `FROM ${IMAGE}`, and the build supplies one of these values:

```bash
--build-arg IMAGE=us-docker.pkg.dev/anthropic-public-registry/images/tunnel-gateway@<gateway-digest>
--build-arg IMAGE=us-docker.pkg.dev/anthropic-public-registry/images/tunnel-client@<client-digest>
```

The first is for `tunnel-gateway`, which runs the setup component and `mcp-proxy`, and the second is for `tunnel-client`. As for ownership, the rebuilt image carries no signature from Anthropic, and the signature check covers only the published images. The company is responsible for keeping the images that it builds current.